**Case study: placing three effort-tuned workloads on AWS**

A retailer runs Claude on AWS and uses the effort parameter, which adjusts how many tokens Claude spends, to balance speed and cost against capability. It has three workloads to place.

**Workload A uses Claude Mythos 5.** The choice is narrow. The Messages API on Amazon Bedrock is the one AWS option that lists effort for Claude Mythos 5. It is missing from Managed Agents on Amazon Bedrock, from Amazon Bedrock (bedrock-runtime) and from Claude Platform on AWS. Before adding other jobs there, the team notes that this Messages API list has just 11 models, fewer than Managed Agents on Amazon Bedrock offers: Claude Mythos 5 and 5.1, Claude Fable 5 and 5.1, Claude Opus 4.7, 4.8, 5 and 5.5, Claude Sonnet 5 and 5.5, and Claude Haiku 5.5.

**Workload B uses Claude Fable 5.2 through both the Messages API and Managed Agents on one platform.** Claude Platform on AWS fits, because its 15 models are the same for both: Claude Fable 5, 5.1 and 5.2; Claude Opus 4.5, 4.6, 4.7, 4.8, 5, 5.5 and 5.6; Claude Sonnet 4.6, 5, 5.5 and 5.6; and Claude Haiku 5.5. It carries no Claude Mythos model, so Workload A cannot join it there.

**Workload C tags products through the Messages API and may later move to another cloud.** The team picks Claude Haiku 5.5 with `output_config.effort` set to `low`. Claude Haiku 5.5 is one of six models with Messages API effort on all three AWS platforms, both Claude Models on Google Cloud offerings and both Microsoft Foundry hostings. The other five are Claude Sonnet 5, Claude Sonnet 5.5, Claude Opus 4.8, Claude Opus 5 and Claude Opus 5.5.